**Claude Mythos 5 on Amazon Bedrock keeps hitting the output cap halfway through the long reports we generate. Is there a way to have it carry on, and would a different model work too?**

Yes. Resumable Messages, a beta feature of the Messages API, let one assistant turn span several requests: a long response pauses, returns a resumption token, and finishes in a later request. On Amazon Bedrock, Claude Mythos 5 is one of ten supported models:

- Claude Fable 5.1 and Claude Fable 5
- Claude Mythos 5.1 and Claude Mythos 5
- Claude Opus 5.5, Claude Opus 5 and Claude Opus 4.8
- Claude Sonnet 5.5 and Claude Sonnet 5
- Claude Haiku 5.5

The feature isn't available in AWS GovCloud. Amazon Bedrock (bedrock-runtime) is a separate offering with its own model list.